**Questions and Answers About Claude Tag**

Claude Tag is Anthropic's product that lets a team tag Claude as @Claude in Slack.

**Does Claude Tag remember earlier conversations?**
It has memory across threads and days within a channel. Its context can draw on prior conversations and on channel-scoped memory, which is memory belonging to that channel. Anthropic's example is a standup held on Monday that can still be referenced on Thursday, with no one needing to repeat what was said.

**Does it come to know the team better over time?**
Anthropic says it does. In its description, Claude's understanding grows the longer it works with a team, covering how the organization thinks, how its decisions get made and who owns what.

**Does Claude act through an employee's login?**
No. Claude has its own account in the organization's systems rather than a borrowed login.

**Can a team find out afterward what Claude did?**
Every use of a credential is logged. Anthropic says that, as a result, there is always an answer to "what did Claude do, and who asked for it?"

**Does Claude Tag work in Microsoft Teams?**
Anthropic's product page lists Microsoft Teams as coming soon. The planned behavior is that users will tag @Claude in Teams, and it will read the conversation, understand the context and respond in real time.